Before a large product announcement, an independent trader wants a sense of the mood around one company's shares. He asks himself whether recent coverage has been favourable and whether other traders are leaning toward a rise or a fall.

Two kinds of data in the Alpha Vantage MCP Server, a listing in the Claude marketplace, speak to those questions. First, the server scores news sentiment by ticker, so he can look at the tone of coverage for that specific symbol. Second, it analyzes options data: options chains, put-call ratios and volume/open-interest ratios. An options chain is the list of option contracts available on a security, and a put-call ratio compares puts with calls. The listing describes these measures as serving market positioning and sentiment analysis, which are the two things the trader is trying to read.